To get a help article about setting up webhook notifications, a support agent using Anthropic's customer-support plugin can type the following:

```
/kb-article Common question: how to set up webhook notifications
```

The text after the command describes the topic. A resolved issue or a ticket reference can go in the same place, because the general form of the `/kb-article` skill's invocation is `/kb-article <resolved issue, ticket reference, or topic description>`.